Three messages reach a cabinetmaker before lunch: a client asks to alter the scope of a kitchen job, a buyer wants a refund, and a customer writes again, more curtly than before. Which should she see herself? Under the triage rules of the inbox-manager skill in Anthropic's Small Business plugin, all three belong in "Needs you," the bucket for mail the owner personally has to act on. The rules give examples for each signal. An owner decision looks like approving a change order, or accepting or declining a job. Money moving looks like an invoice over the owner's threshold, a refund request or a payment dispute. An unhappy customer looks like a complaint, an escalation or a second email with a sharper tone.